After signing in to several Claude Console workspaces over a few weeks, a developer may forget which profile names the `ant` CLI holds. Each of those sign-ins was stored under a profile, and switching with `ant profile activate` or passing `--profile` requires the name. The command that lists the profiles is `ant profile list`, and a name found there can then be made active.

```bash
ant profile list
ant profile activate work
```